**`~/.claude/settings.json`, managed settings and `--settings` as MCP approval sources**

Your user `~/.claude/settings.json`, managed settings, and settings passed with `--settings` are the three sources whose approvals Claude Code still applies in a folder you haven't yet trusted. An approval there covers project-scoped Model Context Protocol (MCP) servers defined in `.mcp.json`, without waiting for the workspace trust dialog. Rejection works regardless of where it is written: a `disabledMcpjsonServers` entry in any settings file still rejects the server it names.